**Do web search and fast mode work in Claude Code on Vertex? A coworker said no, another said yes.**

Both work, with conditions. Claude Code calls this provider Google Cloud (Google managed). It's part of Google Cloud's Agent Platform, formerly Vertex AI, and you select it with `CLAUDE_CODE_USE_VERTEX`.

Web search depends on the model: it's available for Opus 4, Sonnet 4, Haiku 4.5, and later models.

Fast mode depends on both model and location. It works with Opus 5.6 and Fable 5.2, in the global region and in the US and EU multi-regions. If Agent Platform refuses fast mode, Claude Code runs at standard speed.